**Converting a status lookup table to type names: 402 and 403**

*I'm rewriting our Claude API error map so the keys are names instead of numbers. Most rows were obvious, but what do I put for 402 and 403?*

Use `"billing_error"` for 402 and `"permission_error"` for 403. They are separate types with separate statuses. A `billing_error` signals a billing or payment problem, while a `permission_error` says the request is not allowed for the credential that sent it. Neither is retryable. In the Python SDK, the name comes from `.type` on an `APIStatusError`:

```python
except anthropic.APIStatusError as e:
    if e.type == "billing_error":
        ...  # HTTP 402
    elif e.type == "permission_error":
        ...  # HTTP 403
```